Before settling how a Claude ticket router will receive its tickets, look at the APIs that the support ticketing system offers. Sending webhook events to an outside service is one capability, and letting outside code fetch recent tickets is another. Those APIs are the factor that decides between push-based integration, which is webhook-triggered, and pull-based integration, which runs on a schedule.